**Q: So here's my problem: every input I process has different attributes, and I can't list the fields ahead of time. Can Claude tool use still give me JSON?**

Yes. Make the schema open-ended. For cases where the exact JSON object shape isn't known up front, the Claude Cookbook's recipe on extracting structured JSON with tool use (April 3, 2024; Anthropic Python SDK, `claude-haiku-5-5`) defines a tool with no listed properties:

```python
tools = [
    {
        "name": "print_all_characteristics",
        "description": "Prints all characteristics which are provided.",
        "input_schema": {"type": "object", "additionalProperties": True},
    }
]
```

The `input_schema` normally spells out each field; this one declares only an object with `additionalProperties` set to `True`. The prompt then tells Claude how to fill in the tool.